`response.parse()` recovers the normal message object after a raw call in the Anthropic Python SDK. The raw call goes through `.with_raw_response`, a property available on resources such as `client.messages` and on the client itself. The returned response exposes `headers`, and `.parse()` yields the same object that `messages.create()` would have returned, so a single request supplies both.

```python
from anthropic import Anthropic

client = Anthropic()

response = client.messages.with_raw_response.create(
    max_tokens=1024,
    messages=[{"role": "user", "content": "Hello, Claude"}],
    model="claude-opus-5-6",
)

print(response.headers.get("request-id"))
message = response.parse()
print(message.content)
```